**I assumed Anthropic hosts the desktop and does the clicking when I enable computer use. My request came back with tool calls and nothing happened. Is something broken?**

Nothing is broken. Computer use (`computer_toolset_20260801`) is a client toolset, meaning Claude only asks for actions and your application carries them out on a container or virtual machine that you provide.

When the Messages API returns `tool_use` blocks, go through all of them in the order given. For each block, choose a handler from the pair of `toolset_name` (which is `"computer"`) and `name` (the member tool, such as `left_click` or `type`). Then perform the action in your environment with the arguments found in the block's `input`. Afterward, send the outcomes back to Claude as `tool_result` blocks so that it can decide what comes next.